**Conveying mood in a QuickDesign generation**

Mood and vibe belong in the prompt text, while reference images are for pixel-accurate identity. The QuickDesign skill draws that line for nano-banana-2 and Seedance 2.0 R2V (reference-to-video) because, by its account, these models anchor on any image they receive and do not read it as loose inspiration. For that reason the skill tells Claude not to attach attractive but unrelated photos under the label of "style references".